A consultant serves several clients that use Tres Finance, and he wants to see which organization a data pull will run against before it starts.

Step 1 of the `tres-data-collection-commit` skill, in the TRES Finance plugin for Claude Code, covers this. The skill tells Claude to call the TRES MCP tool `get_viewer`, which verifies that the user is authenticated to Tres, and to note the `orgName` that it returns. That name appears later in the confirmation summary, so the user knows which org the commit (the on-chain data collection run) will run against. The skill's example summary shows it like this:

```
  Org:       Acme Labs
```

If `get_viewer` fails, the skill has Claude tell the user that the TRES MCP is not connected and ask them to connect it before continuing.